Nadia's bakery makes wholesale bread for cafés, yet people keep writing to ask for birthday cakes. She usually ignores these messages, since no sale can come of them.

The speed-to-lead skill in Anthropic's Small Business plugin calls these inquiries Out of scope, a bucket covering the wrong service, a location outside the area, a job that is too small, or something the owner does not do. Its instruction is "Still answer these." The reply should say plainly that it isn't a fit and, when possible, name someone who is. For Nadia, that means a short note saying she doesn't make cakes and pointing to a baker who does.

The skill's reasoning is that thirty seconds of honesty in a small market is worth more than the inquiry was. It says owners get real referral flow back from this, and that the alternative is a public review complaining nobody replied.